A tutoring service charts hourly Claude traffic to see when students study. Its developer sends one request per hour, and the chart has holes overnight and at its right-hand edge.

A single request can do the splitting. The Usage and Cost Analytics API (beta) takes an optional `time_bucket_width` of `1m`, `1h`, or `1d`, which divides each combination of grouped dimensions into UTC buckets. Each row's `starting_at` and `ending_at` then mark the bounds of its bucket.

The holes have two possible causes. A bucket without usage or cost produces no row at all. A recent bucket might also lack rows because its data hasn't arrived, so the chart shouldn't treat a missing latest hour as a confirmed zero.

Using the Python SDK:

```python
client = anthropic.Anthropic()

rows = client.beta.organization.analytics.usage.list(
    starting_at="2026-09-01T00:00:00Z",
    ending_at="2026-09-02T00:00:00Z",
    time_bucket_width="1h",
)
```